**I figured Claude Managed Agents through Google Cloud would give me bare sessions and nothing for budgets, permissions or GitHub. Am I right?**

It goes well beyond sessions. Claude Models on Google Cloud (Anthropic managed), where Anthropic runs the Claude API and Google Cloud handles access and billing, provides Claude Managed Agents with sessions plus a list of further features. What you asked about is there as session budgets, permission policies and GitHub access. The list also includes agent configurations, vaults, outcomes, event deltas and async tools in Claude Managed Agents.

The condition to plan around is maturity: every Managed Agents feature listed alongside sessions on this offering carries a beta label, including all eight named above.